**Q: Need to halve the spend on a Claude Sonnet 5.5 agent that fixes repository issues. Will one notch less effort do it, and what do I give up?**

It halved the cost in Anthropic's measurement, and the quality loss was large. On Anthropic's internal agentic-coding benchmark (370 repository tasks, graded by each repository's tests), Claude Sonnet 5.5 at `high`, its default effort level, scored 77.8% for $0.33 USD per attempt. At `medium` it scored 62.7% for $0.16 USD.

That is about 48% of the `high` cost per attempt, in exchange for about 15 points of score. Because effort trades cost for intelligence, check whether your agent can afford that many more failed tasks before changing it.

Both results are from September 24, 2026, with one attempt per task and no advisor model involved.